A senior developer now spends more of her day assigning and reviewing work than typing code, and she wants to know how other experienced engineers describe that change. Christopher Minge, CTO of Vulcan Technologies and formerly at Google, described his own shift in Anthropic's November 2025 article on three YC startups. Working with Claude Code, Anthropic's agentic coding tool, feels to him "a little bit like I have a co-worker at Google who I'm giving all of my ideas and tasks to, and they make mistakes frequently." He named three parts of his role. He delegates to several Claude Code instances, he gets good at checking for common mistakes, and he communicates ideas effectively. Because mistakes were frequent in his experience, checking was a regular part of the job as he described it.